**Anatomy of a finding**

The unit of output in risk detection for self-hosted Claude Managed Agents is the *finding*: a single risky act within a session. Findings come from checks, and a check has a bounded scope. It looks only at the agents that were selected, goes back 28 days, and skips very large sessions. Spend is limited to $2,000 USD a day at list prices.

Each finding carries excerpts from the transcript and a type of risk, for example **Followed a prompt injection**. Most findings, though not all, add a recommended fix and link to the page where it is made. On an agent, the advice might be to turn off tools that it doesn't need or to change a tool's permission. For a vault, it might be to move a secret into the vault or replace the secret. In a memory store, it might be to edit or remove a memory.

A fix can be handed to Claude Code. In the **Fix with Claude Code** area, **Open in** sends a prompt either to Claude Code in the terminal or to Claude Desktop. That prompt asks Claude Code to do three things: confirm the finding, propose the smallest change, and wait for your approval. No prompt is offered for fixes that change a memory or pause an agent.

Dismissal acts on the session's flag. An administrator who chooses **Dismiss session** removes the flag for the whole workspace, which keeps the session out of emails and out of the count toward automatic pause. The action is permanent, although a later review can flag the same session again.